**Removing a cloud credential from Claude Code's managed settings**

Removing the credential is one of two fixes when a cloud credential in a computer's managed settings, such as `AWS_ACCESS_KEY_ID`, keeps Claude Code from using the Enterprise Admin Console connection. That conflict occurs when the console's base URL isn't the provider's own service address. Delete the credential, then ask developers to start Claude Code again. Deletion doesn't cut off existing holders: sessions, background jobs, and programs that already have it can keep using it, including at your base URL. Revoke it at the cloud provider if it must stop working on developers' computers.